**Decision Guide: What Are You Looking For in Slack?**

The slack-search skill, one of the skills in the partner-built Slack plugin in anthropics/knowledge-work-plugins, offers a different route for each kind of target.

**A channel.** Use `slack_search_channels`, which matches on a channel's name or description.

**A person.** Use `slack_search_users`, which looks people up by name, email or role.

**A file.** Set the `content_types="files"` parameter and add a type filter: `type:images`, `type:documents`, `type:pdfs`, `type:spreadsheets` or `type:canvases` (Slack Canvases). The skill's own example is `content_types="files" type:pdfs budget after:2025-01-01`.

**A message whose wording is unknown.** Ask a natural language question, for instance "What is the deadline for project X?" This mode suits fuzzy, conceptual searches.

**A message with specific, exact content.** Choose keyword search, for instance `project X deadline`.

**A message remembered by what it carried.** Content filters select on a message's features. `has:file` finds messages with file attachments, `has:link` those containing links, `has:pin` those that are pinned and `has::emoji:` those with a specific reaction. `is:thread` restricts results to threaded messages. Note the difference between two file-related routes: `has:file` is a filter for messages that have attachments, whereas `content_types="files"` is the parameter for searching files.

**A message from the last few seconds.** Such a message may not show up in search at all, because Slack search is not real-time according to the skill. Read the channel with `slack_read_channel` instead.